**Q: Read-only reviewer subagent. Don't want it spawning anything. How?**

Take the `Agent` tool away from it. Claude Code subagents can spawn other subagents by default, up to three layers below the main conversation, and the `Agent` tool is what they call to do it. The reviewer's definition offers two ways to remove it:

- Leave `Agent` out of the subagent's `tools` list.
- Add `Agent` to the subagent's `disallowedTools`.

Either change keeps that subagent from spawning others with the Agent tool. If you want to stop all of your subagents from delegating with the tool, set the environment variable `CLAUDE_CODE_MAX_SUBAGENT_SPAWN_DEPTH` to `1`.